Employment counsel at a mobile app company is asked whether a developer who will build product features can be brought on as a contractor, and she wants to know which details about the job itself matter. The worker-classification skill in Anthropic's employment-legal plugin has Claude ask four questions about the nature of the work in a proposed engagement.

Claude asks what the person will actually do day-to-day, and whether that work is part of the company's core business or peripheral to it. The skill illustrates the difference: a software engineer at a software company is core, while an IT contractor at a law firm is more peripheral. Claude then asks whether this is a defined project with a clear end or ongoing indefinite work. The last question is how specialized the skill is, including whether the person has expertise the team lacks.